**What does `tag_key_not_list` mean when listing project tag values?**

*We switched a project tag key to accept any value, but its old list is still there. I figured I could keep reading that list through the API, yet I get a 400 with `tag_key_not_list`. Bug?*

No, that's the defined behavior. List Project Tag Values (`GET /v1/organizations/apps/project_tag_keys/{project_tag_key_id}/values`) refuses any tag key whose `allow_any_value` is `true`, answering with HTTP `400` and the error code `tag_key_not_list`. A list left over from before the key was changed to allow any value makes no difference; the request fails all the same. Your code can detect the case by reading `error.details.error_code` in the response body. The endpoint is part of the project tags Admin API, in beta for eligible Claude Enterprise organizations.